**We run several Claude models behind one agent. Does the recommended text for answering a `wait` call work equally well on all of them?**

It doesn't. In Claude API async tools, your application answers Claude's `wait` call, and the text recommended for that answer makes it more likely that you get Claude's reply or report. On Claude Fable 5, the text helps less than on the other models.

Treat it as better odds on any model. Adding a tool that sends the user a message raises the likelihood too, but the two together are no guarantee. Claude can still write text and then call `wait`, and on some models text before a tool call can come back as a `thinking` block that is empty at the default `thinking.display`.